The `design-handoff` skill in Anthropic's design plugin (GitHub repository anthropics/knowledge-work-plugins) ends with three tips for users. The first is to share the Figma link, so that exact measurements, tokens and component info can be pulled. The second is to mention edge cases, for example by asking "What happens with 100 items?", which helps in specifying boundary conditions. The third is to specify the tech stack, as in "We use React + Tailwind", to get relevant implementation notes.